**`AnthropicFoundry` (Anthropic Python SDK)**

`AnthropicFoundry` is the client class that the Anthropic Python SDK provides for working with Foundry. It takes the place of the `Anthropic` class: a program that should reach Claude through Foundry constructs `AnthropicFoundry` and sends its requests through that object. The class is imported from the `anthropic` package and is given credentials along with the name of a Foundry resource.

```python
from anthropic import AnthropicFoundry

client = AnthropicFoundry(
    api_key="...",
    resource="my-resource",
)
```